Choosing between self-serve and sales-assisted doesn't change how an organization's Claude seats are priced, as long as the plan is usage-based, meaning usage is billed apart from seats. In both cases the price is expressed per user per month while the bill comes annually. That shared arrangement is the seat pricing of usage-based Claude Enterprise plans.